**Asking Claude for an alternative analytical path**

The alternative-approach follow-up in consulting case practice asks Claude to describe other valid ways of solving the same case. A sample wording is: "What would a different but equally strong approach look like? Show me an alternative analytical path I could have taken." Seeing those options helps a learner identify gaps in their methodology and expand their analytical toolkit.